Scrolling through half a year of commits, the maintainer of a car-parts lookup bot wants to know which ones could have stopped the Claude API from reusing the bot's long instructions. There are hundreds, and she needs a shortlist.

Claude's prompt caching is a prefix match on exact bytes, rendered in the order `tools`, `system`, `messages`, and a change anywhere invalidates everything after it. Three kinds of change typically break caching that used to work:

- A new dynamic field in the system prompt, such as the current time.
- A feature that rewrites conversation history.
- A tool list that has stopped being deterministic.

She should search for commits of those shapes first. None of them produces an error, so confirmation comes from the response `usage` object: `cache_read_input_tokens`, the tokens served from cache, collapses, often to zero, once the prefix breaks.